**Our IT team wants to roll out MCP connectors in Claude to everyone at once through our identity provider. Is that something we can just switch on?**

The feature you are describing is Anthropic's enterprise-managed auth, and it is in beta. It lets an organization provision MCP connectors for its whole Claude Team or Enterprise account through its identity provider (IdP). To get into the beta, fill out the waitlist form on claude.com, titled "Join the waitlist for enterprise-managed auth", at https://claude.com/form/ema-waitlist. Both Team and Enterprise accounts are named as the plans it covers, so an organization on either one fits the description.